**Decision guide: choosing what to send after Claude responds, with async tools enabled**

This guide covers an application that calls the Claude Messages API directly, on a model that supports async tools (slow tools that run in the background while the conversation continues). The SDK's tool runner doesn't support them. Claude's calls arrive as `tool_use` blocks, and the application's answers go back as `tool_result` blocks.

**First decision: does the loop go on?** Certain stop reasons end it early, `refusal` and `max_tokens` among them, and there are others. On an early end, add any unsent final results to `messages`, stop the background work, and close each running call with a `failed` result. For `max_tokens`, raise the `max_tokens` value and run the program again. If Claude simply ends its turn while a call is running, the loop keeps going.

**Second decision: how is each call answered?** Decide per block, not per response. When Claude calls tools in parallel, one response may hold async calls beside ordinary ones.

| The call | The answer |
|---|---|
| A tool that completes immediately, such as a package lookup | Run it and format a `tool_result` block in reply to that `tool_use` block. |
| A slow tool, such as a test suite | Start it in the background, answer with a running result (a placeholder until the work finishes), and send the final output later as a late result. |
| A quick tool that fails, or a slow tool that can't start | Send a `failed` result, and don't let the error end the loop. |
| The wait tool | Hold the wait call while background work runs. |

The wait tool is declared in the `tools` list, shown here in Python. The 600-second limit is the application's choice:

```python
{"type": "wait_20261101", "name": "wait", "max_wait_seconds": 600}
```